A university department has laptops on mixed Claude Desktop releases, and Tom, its part-time administrator, is drafting the reply his settings service should send. He wonders whether he can use his own field names. A bootstrap server, the HTTPS endpoint that returns a user's configuration, must answer `200 OK` with `Content-Type: application/json` and a JSON object whose keys are a subset of the published response schema. Those keys use the exact managed-configuration key names, and the app ignores any key that it doesn't recognize, so invented names do nothing. For laptops running a release before Claude Desktop 19.28495.0, Tom returns the earlier name of any key that has one. Values need care as well: an invalid value is not always skipped, and it can turn a restriction on.